A wildlife biologist complains that Claude sends her back to the sign-in screen every couple of hours, although Ken, the tenant administrator, remembers choosing a much longer window. In Claude for Government, two settings are worth checking first: **Session idle timeout**, which signs out inactive members, and **Maximum session length**, which ends sessions even for active ones. A level below the tenant, such as an organization, can shorten either one, so Ken needs to learn which level set her values.

On the **Config** page in the admin portal, he selects **Compare config across levels** and chooses the biologist as the member. The comparison shows each level's value and the one that applies to her. Members can also be asked to sign in for reasons other than these two settings.